**What happens if cancel-ralph is run with no loop active?**

The command instructs Claude to reply "No active Ralph loop found." In the Ralph Loop plugin for Claude Code (from the anthropics/claude-plugins-official repository), cancel-ralph begins by having Claude check whether the loop's file, `.claude/ralph-loop.local.md`, exists. The check is this Bash command:

```bash
test -f .claude/ralph-loop.local.md && echo "EXISTS" || echo "NOT_FOUND"
```

It prints `EXISTS` when the file is there and `NOT_FOUND` when it is missing. A `NOT_FOUND` result leads to the message above. The steps that read and remove the file are given only for the `EXISTS` case. A Ralph loop, for reference, is the plugin's cycle of feeding Claude the same prompt repeatedly until the task is complete.